**"Set sync start date for wallet X on Polygon" in tres-settings-management**

This workflow in the tres-settings-management skill (TRES Finance plugin for Claude Code) changes `minLastSyncedAt`, the sync start date, for one wallet on Polygon. The skill instructs Claude to resolve the wallet address to an internal account `id`, read the current value, show the before and after, ask for approval, and then execute the change:

```graphql
internalAccount(identifier: "0x...")
platformSettings(platform: POLYGON, internalAccountId: {id})
setPlatformSettings(platform: POLYGON, internalAccountId: {id}, minLastSyncedAt: "2025-01-01T00:00:00+00:00")
```

The date in the last call is an example value.